The claude-tag-oncall plugin, a set of oncall skills for @Claude in Slack from the anthropics/claude-tag-plugins repository, has a suggested rollout of five steps in its README. A team first sets up oncall with `oncall-init`, then starts with the rotation handoff. Third, it asks for sitreps (short situation reports) during real incidents. Fourth, it uses `incident-investigate` on real incidents and alerts with a person working alongside. The fifth step adds a periodic self-review routine, plus any other sweeps the team wants.